**Q: What does the ranking script in StockPilot's `supplier-selection` skill look like? I'd like to see how it loads the data.**

The skill, from Anthropic's StockPilot workshop, gives Claude an example shape built on Python's `csv.DictReader`:

```python
import csv
sku = "SKU-0057"
catalog = [r for r in csv.DictReader(open("/mnt/user/data/supplier_catalog.csv")) if r["sku"] == sku]
suppliers = {r["supplier_id"]: r for r in csv.DictReader(open("/mnt/user/data/suppliers.csv"))}
# join, normalize, score, sort — print the winner as JSON
```

Two structures come out of it. `catalog` is a list holding only the catalog rows for the chosen SKU, the code of the product being ordered. `suppliers` is a dictionary of supplier rows keyed by `supplier_id`. The example stops there and leaves the remaining steps as a comment: join the two, normalize, score, sort, and print the winner as JSON.